An evaluator has to design a trial of an AI tool for field health teams and isn't sure what the trial should test. The International Rescue Committee's (IRC) 2025 pilot with Claude Enterprise offers one set of questions. "We went into this truly as an experiment," said Kristy Crabtree, the IRC's global lead of technology for programs. She listed three things to find out. The first was technical: could Claude efficiently generate high quality visualizations from data in inconsistent formats, taken from tally sheets? The second concerned confidence: "Will people trust these visualizations?" The third concerned use: would people bring the visualizations into their decision-making around programs? The evaluator can borrow that sequence of quality, trust and use.